**Once the MCP server is attached mid-chat, I figured the beta headers had done their job and I could drop them. Right? And does the API re-query my server on every turn?**

Keep the headers. After you add an MCP connector server to a running Messages API conversation (beta), each follow-up request still needs both: `inline-tools-2026-09-15` and the `mcp-client` header you chose (`mcp-client-2026-09-15` or `mcp-client-2026-11-21`).

Also return the assistant message exactly as you received it. That message begins with an `mcp_tool_listing` block, which records the tool list that the API fetched from the server. With the message unchanged and both headers present, the API takes the tool list from that block and does not ask the server for it again.